Consumer agents are the customer-facing half of Anthropic's Claude commerce agent blueprint. A consumer agent embeds a conversational layer in a company's app to help customers move from intent to the company's cart. Five skills are listed for it:

- Catalog search and discovery
- Planning and shopping lists
- Cart actions and checkout
- Customer care
- Personalization and memory